A team that wants its Claude federation setup defined in code, provisioned by a CI pipeline, or repeated across several organizations does not have to build it by hand in the Claude Console. Service accounts, federation issuers and federation rules, the resources of Workload Identity Federation (WIF), can all be created and managed programmatically. The tool for this job is the Claude Admin API, whose WIF endpoints sit under `/v1/organizations`.